An HTTP 400 alone does not say why an organization invite failed in the Claude API, because several codes share that status. They are `invite_already_exists`, `already_member`, `org_member_limit_exceeded`, `email_domain_not_allowed`, `cannot_invite_emails_with_unverified_domains`, `rbac_group_grants_owner_access`, and `rbac_group_owner_access_unconfirmed`. A 403 may carry `sandbox_egress_restricted`, and general HTTP errors remain possible too. For the beta Create Invite endpoint, `POST /v1/organizations/invites`, the specific code is the value of `error.details.error_code` in the response body.